**Q: I was trying to create a file with one of Zoom's MCP tools and got `400 invalid param` back. Did my request even get through to Zoom?**

It did. An upstream `400 invalid param` error means the MCP tool reached the downstream Zoom API, but one of the arguments passed to it was invalid. The troubleshooting guide in the Zoom plugin for Claude describes one observed case much like yours: calling `create_file_with_content` with a bogus `parent_id`.

The fix is to remove the bad argument or replace it with a valid value, and then retry the tool call. If you supplied a `parent_id`, check it first, keeping in mind that a different argument could be the invalid one.